A tabletop campaign helper built on Claude Opus 5.6 folds the first twenty sessions into a short recap that its own code writes, then keeps the latest exchanges word for word. Requests start returning 400 errors.

Claude Opus 5.6 has preserved thinking, so the Claude API checks each thinking block against the conversation that preceded it. This is the prefix check, and the recap broke it for every turn that stayed.

The developer has two fixes to pick from:

1. Strip the thinking out of the kept turns before sending the request.
2. Leave the thinking in and send `"drop_block"`. This choice relies on the `thinking.block_binding` setting and the `thinking-binding-controls-2026-08-01` beta in the `anthropic-beta` header.

With either fix, Claude Opus 5.6 still reads the kept turns, only without their thinking.